# How the Grafana HTTP API Is Laid Out

Anthropic's claude-tag-plugins repository on GitHub holds plugins that connect @claude to SaaS services, one plugin per service. The Grafana plugin contains a skill named grafana-api, and that skill ships with an endpoint reference for the Grafana HTTP API. The conventions below come from that reference.

Every request is sent to the instance address `${GRAFANA_URL}` and carries a bearer token. A request that has a body also declares its content type:

```
Authorization: Bearer ${GRAFANA_TOKEN}
Content-Type: application/json     # on any request with a body
```

`GET /api/health` needs no authentication, and it answers with `{"database":"ok","version":"..."}`. Three other endpoints describe the caller and the instance. `GET /api/user` identifies the authenticated user or service account, `GET /api/org` names the token's current org, and `GET /api/frontend/settings` returns instance configuration such as the default datasource and feature toggles.

The reference explains that Grafana's API grew organically, so its paths are not versioned consistently. Most routes sit under `/api/`. Beginning with Grafana 13, those routes are flagged as legacy in favor of Kubernetes-style resource APIs under `/apis/<group>.grafana.app/...`. According to the reference, the legacy routes are not being disabled and remain fully operative on current Grafana Cloud and self-hosted instances.

Alerting uses three prefixes of its own:

| Family | Prefix |
|---|---|
| Unified-alerting provisioning | `/api/v1/provisioning/` |
| Alertmanager-compatible endpoints | `/api/alertmanager/{am_name}/api/v2/` |
| Prometheus-compatible reads of rule state | `/api/prometheus/{am_name}/api/v1/` |

The placeholder `{am_name}` takes the value `grafana` for the built-in Alertmanager. For an external Alertmanager, it takes that datasource's UID.